A paralegal at a telecom equipment firm is preparing an agenda for a call with patent counsel and needs to know what to ask about a competitor's patent.

The `fto-triage` skill in the ip-legal plugin of Anthropic's claude-for-legal repository gives five examples of open questions that a real freedom-to-operate study would answer:

- Is the patent enforceable? This covers whether the assignee is named, standing issues, inventorship defects and recorded assignments.
- What did the applicant say about a term in prosecution, and does that limit the claim?
- Has the claim been through an IPR (inter partes review) or reexamination, and what did the PTAB (Patent Trial and Appeal Board) say about scope or validity?
- Is a license already available, through a standards pool, patent marking or an open patent non-assertion commitment?
- What is the assignee's real-world enforcement history?

The triage lists such questions for each patent and leaves them unanswered.